**Telling automations apart in the gateway audit log**

An audit entry reading `admin-key:<id>` on a Claude apps gateway identifies the key that made an admin API call. Issuing separate keys to Terraform, to CI, and to every other automation keeps those entries distinguishable. The caller sends its key in the `x-api-key` header. An automation that only issues `GET` requests can use a key listed in `admin.read_keys`, while one that creates or updates spend caps needs the full access given by `admin.write_keys`.